**An empty ID in a memory path conflict**

A path conflict error from the beta Memories API for Claude Managed Agents memory stores can arrive with an empty string where the blocking memory's ID would be. This means the memory that stopped the write couldn't be identified, and the right response is to retry the request. Otherwise the value is a `mem_...` ID naming the blocker. The field in question is `conflicting_memory_id` on a `memory_path_conflict_error`.